How a brand shows up when AI assistants answer questions can be examined from Claude, with visibility reported prompt by prompt. The Claude marketplace listing for the Ubersuggest plugin gives this capability the name AI Search Visibility. Three brand-related names appear among the plugin's tools: `brand_visibility_overview`, `brand_prompts` and `brand_config`.